**Before our cloud admin agrees to run Anthropic's account-linking setup, he wants to know that there's a documented way to back the permissions out later. Is there one, and does it break anything?**

Yes. After linking, the cloud account has its own page in Anthropic's Verification Portal, and the **How to revoke** section on that page explains how to remove the verification access granted during setup. He can remove it whenever he likes.

Tell him about two consequences. First, the account stays linked, because removing the access doesn't unlink it. Unlinking goes through your Anthropic account team or Anthropic support. Second, if the account is an AWS account or a Google Cloud project, you can't refresh the linked account in the portal until the access is granted again.